A solo founder building a nutrition side project runs her first automated test of a Claude prompt and sees a dismal average. She assumes she has broken the setup and considers giving up on testing.

Low scores for an initial prompt are expected in prompt evaluation, the automated testing of prompts. Claude Academy's "Claude with Amazon Bedrock" course shows this with its own example. Its naive prompt for one-day athlete meal plans asks "What should this person eat?" and lists height, weight, goal and dietary restrictions. Across 50 test cases, that prompt averaged only 2.3 out of 10 with a 0.0 percent pass rate.

A result like that is a baseline, a clear starting score to improve from. She records her number, applies a prompt engineering technique such as being more specific, and re-evaluates to check that the score went up.